**Where did the running commentary go?**

*My coding agent, built on the Claude API, chains a dozen tool calls. I expected little notes such as "checking the config next," but the interface shows nothing for long stretches. I only render `text` blocks. Is Claude not writing notes?*

It may be writing them somewhere you aren't displaying. On the Claude models that write progress updates, which are notes between tool calls, those notes come back as thinking blocks, not as text blocks. These blocks are empty by default, so the agent looks silent while it works.

The fix is to show progress updates in your application. Only some models write them, so confirm that the model you use is one of those before you rework the interface.